Two actions by an Owner make up the response to one kind of exposure on a Claude Enterprise research preview MCP tunnel: rotate the credential, and get in touch with the Anthropic account team. Plan for a disruption, since tunnel clients using the credential are disconnected by the rotation. This applies to the tunnel's **Beta token**. It must be rotated because it lacks the **Revoke** option that an Owner would select for a setup token or a connect token.